Moving environment management code for Claude Managed Agents (beta) from Python or TypeScript to Go changes two verbs and the capitalization. Making an environment is `client.beta.environments.create` in the first two languages and `client.Beta.Environments.New` in Go. Fetching one is `retrieve` versus `Get`. The remaining methods, `update`, `list`, `delete` and `archive`, become `Update`, `List`, `Delete` and `Archive`. Whichever SDK makes the call, an archived environment is in its terminal state and has no unarchive.